A contractor moves her Zoom session bot into a Docker container, which has no speaker or microphone, and needs audio devices for it.

For the Zoom Video SDK on headless Linux, such as Docker or WSL, the Zoom plugin's video-sdk/linux skill describes two routes. The first installs and starts PulseAudio, creates a virtual speaker and a virtual microphone with `pactl`, and writes a small `zoomus.conf` file:

```bash
sudo apt install -y pulseaudio
pulseaudio --start

pactl load-module module-null-sink sink_name=virtual_speaker
pactl load-module module-null-source source_name=virtual_mic

mkdir -p ~/.config
cat > ~/.config/zoomus.conf << EOF
[General]
system.audio.type=default
EOF
```

The setting `system.audio.type=default` belongs under the `[General]` heading in `~/.config/zoomus.conf`. The alternative route lives in her C++ code: she can use the SDK's `IZoomVideoSDKVirtualAudioSpeaker` and `IZoomVideoSDKVirtualAudioMic` interfaces instead.